**What actually runs the agent's session inside a self-hosted Claude Managed Agents sandbox pod, and what becomes of the pod afterwards? I figured it's always deleted.**

The pod's `worker` container does the work, running this command for that one session:

```sh
ant beta:worker run
```

It operates on a `/workspace` volume as a different user, and it holds neither of the credentials that the pod's `fetch` container uses to prove identity: the Kubernetes service-account token (upstream Agent Sandbox controller) or the nonce, a random per-sandbox value (GKE add-on).

Deletion is not automatic in every case. When the worker exits, the `cma-dispatcher` pod deletes the sandbox if the session is over. If the session is not over, the dispatcher suspends the sandbox.